Your bucket's KMS key has to stay enabled for the whole time you keep an Enterprise Frontier Safeguards (EFS, beta) customer-owned Amazon S3 bucket. Two actions are to be avoided: disabling the key and scheduling it for deletion. Either one makes writes to the bucket and reads from it begin to fail, and the remedy is to restore the key. The rule also covers a bucket you're keeping after moving workspaces elsewhere.